**`allowManagedPermissionRulesOnly` and the sandbox**

`allowManagedPermissionRulesOnly` was extended in Claude Code 2.1.359 (January 5, 2027) to cover the sandbox, with HTTP hooks included. The release marked this as a breaking change. It pointed to two settings for granting access under it: sites go in `sandbox.network.allowedDomains`, and folders go in `sandbox.filesystem.allowWrite`.